**Q: If I wrap Claude chats in a Python class, should the system prompt go out only with the first request?**

Send it with every request. The Claude API is stateless, so each call carries the model and system prompt again. The `ConversationManager` pattern for the Anthropic Python SDK makes that painless by storing both once in the constructor:

```python
class ConversationManager:
    def __init__(self, client: anthropic.Anthropic, model: str, system: str = None):
        self.client = client
        self.model = model
        self.system = system
        self.messages = []
```

Its `send` method then passes them along on each turn:

```python
response = self.client.messages.create(
    model=self.model,
    max_tokens=kwargs.get("max_tokens", 16000),
    system=self.system,
    messages=self.messages,
    **kwargs
)
```

`self.model` and `self.system` stay fixed for the conversation. Only `self.messages` grows as turns are added.